Consider someone whose default model lacks support for Claude Code's Auto permission mode, and who opens a link naming a model that has it. The Claude mobile app stays on that person's default and disregards the linked model. The reason is a rule for `https://claude.ai/code/new` links, the addresses that prefill a new Claude Code session: a link is not allowed to hand out access to Auto mode. The `model` parameter is therefore dropped whenever honoring it would move a person from a default without Auto mode to a model with it.